**If I list a cheap worker, all delegated work goes to it, right?**

*I added my small-model worker to `predefined_agents` in Claude Managed Agents (beta) and figured that settled who does the reading.*

Listing the worker is not enough with the `multiagent_20261001` type, because two other routes are on by default. Inline agents are agents that the orchestrator defines itself, and they would run on the orchestrator's model, the expensive one in a frontier-planner setup. Workflow runs have the server execute a program that the orchestrator writes to run many agents and combine what they return. With either left on, the orchestrator could hand work to agents other than your worker. Disable both in the Python `multiagent` argument, where `worker` is your existing worker agent:

```python
multiagent = {
    "type": "multiagent_20261001",
    "subagents": {
        "type": "enabled",
        "inline_agents": {"type": "disabled"},
        "predefined_agents": [{"type": "agent", "id": worker.id}],
    },
    "workflows": {"type": "disabled"},
}
```

Every delegated task then goes to the listed worker.